A `user.message` event placed in `initial_events` becomes the first message of a new session on a self-hosted Claude Managed Agents server. Its `content` is a list of blocks. In the Python SDK, pass it to `client.beta.sessions.create` next to `agent` and `environment_id`:

```python
import os

from anthropic import Anthropic

client = Anthropic()

session = client.beta.sessions.create(
    agent=os.environ["AGENT_ID"],
    environment_id=os.environ["ENVIRONMENT_ID"],
    initial_events=[
        {
            "type": "user.message",
            "content": [{"type": "text", "text": "Count the files in the working directory."}],
        },
    ],
)
print(session.id)
```

That single request creates the session and delivers the message. The printed ID starts with `sesn_`, and the agent gets to work immediately.